**Experienced team, old habit: we stay on older Claude versions because upgrades always raise the bill. Still true?**

That rule doesn't hold. In Anthropic's coding tests, most upgrades to a newer version cost less per solved task. The opposite rule fails too: a newer model can raise or lower your cost per task, so test the upgrade on your own tasks before you switch. The number to compare is cost per completed task, not price per token. Run the same set of tasks on both versions, total the spend for each, and divide by the number of tasks completed. Anthropic's results are internal and directional, so your own figure should decide.